# Case study: a question about a reply from a deleted session

An administrator of a self-hosted Claude Managed Agents server is asked who was behind a model reply produced three weeks ago. The server has a database, uses single sign-on, calls the Claude API, and keeps the default retention for reply records.

**The session is gone.** A developer deleted it through the API last week. That removed the session and its history from the database, and the server kept only the session's ID. The delete went through, although the server can refuse one while a session is running. Had the developer only archived the session, its history would still be there, because the server doesn't delete sessions for their age.

**The reply record is still there.** The server keeps a record of each model reply for 45 days by default, even after the session is deleted. From it, the administrator gets IDs and the identifiers of the people involved, which can be email addresses under single sign-on. The record can't show what was said, since it holds no conversation content.

**The transcript was the organization's to store.** With self-hosted Managed Agents, you store each session's transcript, meaning its history, yourself. Self-hosted sandboxes work differently: you host only the sandboxes, Anthropic runs the rest and stores transcripts until you delete them, and legacy zero data retention (Legacy ZDR) doesn't cover those transcripts.

**The conversation did leave the network.** Model calls carried it to the Claude API, under the organization's data retention agreement and settings with Anthropic. A Legacy ZDR arrangement, if one exists, covers such calls like other Messages API calls, and Anthropic's commercial data retention policy describes standard retention. Some models have their own retention requirement, which applies wherever they're offered.